**Where does the strict flag go?**

*Someone mentioned "strict" for Claude tools. Is that a request-level switch?*

It goes on the tool definition. Add `strict: true` to a custom tool, one whose schema you wrote, and strict tool use makes Claude's calls to that tool follow your schema. In the Python SDK, the entry in the `tools` list looks like this:

```python
tools = [
    {
        "name": "get_weather",
        "description": "Get the current weather for a given location.",
        "strict": True,
        "input_schema": {
            "type": "object",
            "properties": {"location": {"type": "string"}},
            "required": ["location"],
        },
    }
]
```

The flag concerns the shape of a call. Whether Claude makes a call in the first place is governed by `tool_choice` and can be steered through the system prompt.